**Who pays when Claude runs code for a linked customer?**

*Working out costs for a data analysis feature on the Claude API. Our customers are linked and cover their own usage. Does that extend to code execution?*

Not to the billable code execution features. In the linked billing beta, a request that bills a customer and uses them is rejected with a `400 invalid_request_error` and no error code. To run such a request, send it as your operator service account (the service account that operates your OAuth app), billed to you, and count the cost as your own.

Check your organization's status before you commit to the feature. If Anthropic has limited your organization to billing customers, it can't pay for requests itself, so this route is closed to it.